**Headers for archiving a tunnel certificate: which ones are accepted, and can I skip the beta one?**

The Archive Tunnel Certificate endpoint of the Claude API (`POST /v1/tunnels/{tunnel_id}/certificates/{certificate_id}/archive`) defines three headers:

- `anthropic-version`, an optional string
- `anthropic-workspace-id`, an optional string
- `anthropic-beta`, an array of beta names

Don't skip the beta one. Although the endpoint's header schema marks `anthropic-beta` as optional, the Tunnels API that this endpoint belongs to requires it to carry `mcp-tunnels-2026-06-22`, so send `anthropic-beta: mcp-tunnels-2026-06-22` on the request. The Tunnels API is in research preview, and it may change without a deprecation period.